# Troubleshooting: Slow Requests After Adopting Structured Outputs

**Context.** Structured outputs is the Claude API feature that enforces an output shape defined by a schema. It is the right choice when a free-text answer would open with a preamble or would have to be parsed by the application. The entries below cover waits that can appear once it is in use.

## The first request after a schema edit is slow

*Cause:* a new or changed schema has to compile, and the request pays that wait one time.

*Response:* expect the delay whenever the schema changes, and keep edits infrequent.

## Nearly every request is slow

*Likely cause:* the application generates a schema per request, for example by inserting request-specific field names. Each schema that differs from earlier ones is new and pays its own compile wait.

*Fix:* stop generating schemas per request. Keep the schemas stable, and keep the tool set stable too.

## A rarely used endpoint is slow again after a quiet period

*Cause:* a compiled schema stays cached only for a while after its last use. Once it has dropped out, the compiled form is no longer there to reuse.

*Response:* account for this when timing low-traffic paths. A stable schema reused across requests gets the most from that cache.

## A turn in the middle of a conversation misses the prompt cache

*Cause:* the structured outputs format changed partway through the conversation. Such a change invalidates the prompt cache, the stored prefix of earlier input, and uncached input tokens add to time to first token.

*Fix:* choose the format at the start and hold it for the whole conversation.